Two kinds of workspace can serve as alternatives when calls to a Claude model with a data retention requirement are failing for lack of authorization. One runs on Anthropic-managed storage, which means Anthropic keeps encrypted copies of prompts and responses. The other uses Enterprise Frontier Safeguards (EFS), a beta Zero Data Retention (ZDR) offering. The failure occurs in workspaces on Legacy ZDR, which may use such a model only when Anthropic has authorized the organization to use it under Legacy ZDR.